Web search and fetch in Claude Desktop on 3P, the desktop app configured with a third-party inference provider, depend on the provider and the admin's settings. Google Cloud and Microsoft Foundry offer native search. Amazon Bedrock doesn't, so admins on Bedrock add a search provider. In Chat and Cowork, fetch reaches only the hosts the admin allows. Users should know that search may look different and that Claude may only be able to open approved sites.